# Error reference: External Storage activate and delete requests

Scope: the Admin API calls `client.beta.organization.external_storage.activate(...)` and `.delete(...)` in the Python SDK, used for customer-owned storage on Google Cloud Storage. The feature belongs to Enterprise Frontier Safeguards, which is in beta. An External Storage is Anthropic's record of your bucket.

Start with `error.details.error_code`. Whether the field is present tells you as much as its value does.

| Request | What comes back | Cause | Response |
| --- | --- | --- | --- |
| Activate | 400, `storage_verification_failed` | A setup check failed | Act on every `message` in `error.details.failed_checks`, then resend |
| Activate | 400, no error code | Anthropic refused the region, project number or bucket name | Follow the error's `message` |
| Activate, or attach to a workspace | 503, no error code | Anthropic couldn't run its check | Retry in a few minutes |
| Delete | `external_storage_in_use` | A workspace has used the bucket | Contact your Anthropic account team |
| Delete | `external_storage_in_workspace_policy` | Your organization's policy lists the bucket | Remove it from the policy in the Claude Console, then delete again |

Three rows need more detail.

After `storage_verification_failed`, a fix may mean running `terraform apply` again. In that case, let 10 minutes pass before the next activate request. A `message` can also tell you to create new External Storage, and then the new record is the one to activate.

A 503 without a code reports that the check never ran, which differs from a check that ran and failed. If retries keep producing it, take it to your Anthropic account team.

Detaching workspaces won't clear `external_storage_in_use`. Once used, the record's status remains `active` or `draining` even after the final detach.